Diego reviews drafts for several agents and often cannot tell at a glance who a message is for, where it will be sent, or what mood it is aiming for. He asks how Claude's drafts are labeled.

In Anthropic's customer-support plugin (anthropics/knowledge-work-plugins), the output template of the /draft-response skill places a four-line header above the response text:

```
## Draft Response

**To:** [Customer contact name]
**Re:** [Subject/topic]
**Channel:** [Email / Ticket / Chat]
**Tone:** [Empathetic / Professional / Technical / Celebratory / Candid]

---

[Draft response text]
```

The header gives the recipient, the subject, one of three channels and a tone drawn from five options. Diego can read those four lines first, so a celebratory tone chosen for bad news or a chat format chosen for an email would be visible before he reaches the body.